**Q: New to Claude Approvals. For the `model` line in my classifier's `def.yml`, can I put any Claude model I like?**

Not any model. The `model` key, which picks the Claude model that answers the classifier's question, takes one of two things: a model family in lower case, such as `opus` or `sonnet`, or the exact Claude API ID of a generally available model.

```yaml
model: opus
```

Two more conditions apply. The model has to support auto mode, and your organization's list of allowed models applies to these runs. The key is required, so every definition names a model. Claude Approvals is in public beta for Team and Enterprise organizations.